An answer to you, or a follow-up run, can come once the session's agent in Claude Managed Agents has read what its multi-agent program did. The agent gets a turn for that reading when the program's execution ends, although certain cases delay the turn or omit it. That execution, which the server carries out in the background, is called a workflow run and is in beta.